"Why is half this list people who only need us once a year?" asks the owner of a chimney-sweeping company, looking at a spreadsheet of customers who haven't booked in six months. He built it by comparing everyone with the company's average gap between jobs.

The review-reputation skill in Anthropic's Small Business plugin names this exact failure. Its churn guidance says that comparing every customer to a single company-wide average produces a list full of annual customers who are perfectly happy. It has Claude set the rhythm per customer: someone counts as quiet when their gap has stretched well past their own normal interval.

The skill's example table shows the difference. Kirby St. LLC, with a normal interval of 12 months and a current gap of 13, reads "Normal — leave alone." Dana R., normally every 3 months and now at 7, reads "Quiet — worth a call."